The internal use or customer use question is one that Anthropic's Verification Portal can ask during the Enterprise Frontier Safeguards (EFS, in beta) application started from a software vendor's link. It can appear when the company links a cloud account in the application, and it asks which of the two uses that account is for. The answer deserves care the first time, because changing it later can take a support request.